Following a coworker's instructions, a real estate assistant hunts for the option that lets Claude go online and finds nothing to click. She suspects her account is broken. If she has the new Claude experience, nothing is missing: it has no web search toggle. Web search is the feature that lets Claude search the internet for up-to-date information, and in the new experience Claude searches the web when it helps.

Her coworker's steps (click the "+" button in the lower left corner of the chat window, then select "Web search") apply outside the new experience. She can simply ask her question while using a supported model such as Sonnet 5. A missing option can have another cause on Team or Enterprise plan accounts, where an Owner or Primary Owner must first enable web search in Organization settings > Capabilities.